"Nothing was misrouted, so I scored it as a pass," a developer at an online pharmacy-supplies wholesaler says about a test ticket that Claude declined to label. The accuracy figure now includes a ticket that never got a category.

Anthropic's Python evaluation example for ticket routing, run on Claude Haiku 5.5 (`claude-haiku-5-5`), scores such a case as a wrong classification. A declined request comes back from the Claude API with `stop_reason` equal to `"refusal"`, and the function handles it this way:

```python
usage = message.usage
if message.stop_reason == "refusal":
    return "", "", False, usage
```

The four values are an empty summary, an empty intent (the category label), `False` for correctness, and the call's token usage. Returning instead of raising an error means that one refusal doesn't stop the evaluation. The usage is still handed back because some refusals are billed, so it belongs in the cost calculation.